**Your Claude Code mod's row is missing while another mod's shows**

Three things can make a mod's drawing above the prompt disappear while a neighbor's stays visible: an invalid tree returned by your `ui.render` hook, a combined size of all rows that goes over a limit, or a different mod that hides or covers your row. These are the causes to check because Claude Code v2.1.323 and later gives every mod that draws above the prompt a row of its own. That area is called the band.